**Reading or changing a single organization API key in Go**

One path, /v1/organizations/api_keys/{api_key_id}, addresses a single API key of an organization, and the HTTP verb decides what happens. A GET request reads the key, and a POST request updates it. In the Anthropic Go SDK, the read is the beta method `client.Beta.Organization.APIKeys.Get`, which needs only the context and the key's ID. The write is `client.Beta.Organization.APIKeys.Update`, which also needs a body of type `anthropic.BetaOrganizationAPIKeyUpdateParams`. Either way the caller receives an `*anthropic.BetaAPIKey` and an `error`.

```go
key, err := client.Beta.Organization.APIKeys.Get(ctx, apiKeyID)

// body is an anthropic.BetaOrganizationAPIKeyUpdateParams
key, err = client.Beta.Organization.APIKeys.Update(ctx, apiKeyID, body)
```